**Q: Two of our MCP tunnel installs live on one cluster and a third is shut down. For the CA check in Claude Enterprise, can I print a single fingerprint per cluster and ignore the stopped one?**

No. Print the certificate authority (CA) fingerprint for every install of the tunnel. Stopped installs count, and so do installs that share a cluster or a host.

On Helm, target each install by its own name and its own cluster context. On Docker Compose, work from each install's own deployment directory. One detail helps when you read the results: an added host uses the CA of its first host.

An Owner then compares your fingerprints with **Certificates** on the tunnel's page.